**Exercise: repair a Python call to Claude in Microsoft Foundry**

*Setup.* A Foundry resource named `example-resource` contains one deployment of Claude Opus 5.6, created with the custom name `my-claude-deployment`. A deployment is the model instance that the API calls. Find the two faults in this script, which uses Anthropic's Python SDK.

```python
import os
from anthropic import AnthropicFoundry

client = AnthropicFoundry(
    api_key=os.environ.get("ANTHROPIC_FOUNDRY_API_KEY"),
    resource="example-resource",
    base_url="https://example-resource.services.ai.azure.com/anthropic/",
)

message = client.messages.create(
    model="claude-opus-5-6",
    max_tokens=1024,
    messages=[{"role": "user", "content": "Hello!"}],
)
```

*What is already right.* `AnthropicFoundry` is the Python client class for Foundry, it comes from the `anthropic` package, and `client.messages.create` receives `model`, `max_tokens` and `messages`.

*Fault one.* The constructor receives both `resource` and `base_url`, which are mutually exclusive. Along with the API key, the client needs just one of them. Keeping `resource` loses nothing here, since the SDK turns it into `https://{resource}.services.ai.azure.com/anthropic/`, the same address that was written out by hand.

*Fault two.* `claude-opus-5-6` is the model ID. On Foundry, `model` takes the deployment name. The ID would be correct had the deployment kept its default name, but this one was customized.

*Solution.*

```python
import os
from anthropic import AnthropicFoundry

client = AnthropicFoundry(
    api_key=os.environ.get("ANTHROPIC_FOUNDRY_API_KEY"),
    resource="example-resource",
)

message = client.messages.create(
    model="my-claude-deployment",
    max_tokens=1024,
    messages=[{"role": "user", "content": "Hello!"}],
)
print(message.content)
```

Deleting `resource` and keeping `base_url` would be an equally valid repair of the first fault.